**Reading a single eval run in a Claude cost search**

An eval-driven cost search for a Claude API application often proceeds as a walk over a grid. Each cell pairs one Claude model with one effort level, and the walk looks for the cheapest cell that clears a quality floor. Most cells get one eval pass, so it matters what one pass can prove.

A single pass answers a yes-or-no question: did this cell clear the floor? It cannot rank cells against each other. Sampling alone can move a score by several points, and one recorded small-set example swung about 8 points, ±6 across repeats. A cell that scores three points above its neighbor on one run may be no better than that neighbor.

What one run does report honestly is telemetry. Realized thinking tokens, output tokens and tool rounds per case describe how the configuration behaved, and they deserve more trust than a small score difference.

The size of the sampling swing on a given eval is called its noise bar, and it should be measured before the walk begins. There are two ways to get it. One is to repeat runs of the incumbent configuration, meaning the current best setup. The other is to compute pass@k over results files that already exist. With that number in hand, two decisions have something concrete to use: the margin by which a cell must clear the quality floor, and the rule for promoting a cell to become the new incumbent. A walk that starts without a noise bar has no way to tell whether a narrow pass is a real result or a lucky draw.